**Q: Our Claude Code sessions make far more requests than there are OIDC token events in the Compliance API. Are events being dropped?**

They are not recorded per request. `ccr_agent_proxy_anthropic_oidc_token_minted` is logged once each time the Claude Code agent proxy issues a fresh short-lived identity token for an anthropic_oidc credential. `ccr_agent_proxy_anthropic_oidc_token_exchanged` is logged once per call that exchanges a minted token for short-lived credentials in your organization's own cloud. It applies only to exchange targets such as "aws" and "gcp", because the "direct" target has no exchange step.

A request served from the token cache mints nothing, and one served from the exchanged-credential cache exchanges nothing, so the matching event is absent from `GET /v1/compliance/activities`. Per-request detail is in the agent proxy network events.